# Troubleshooting: A Dollar Amount in a Skill Turns Into Another Word

**Affected products:** Claude Code and Claude Desktop on third-party (3P)

**Symptom.** A custom skill's `SKILL.md` instructions contain a line such as "Flag any purchase above $5,000." Someone selects the skill with `/`, types some words after it, and part of the amount is swapped for one of those words.

**Cause.** Both products can read the `$5` at the start of `$5,000` as an argument placeholder, a marker that stands for text typed after the skill is selected. The `$5` can therefore become a word that someone enters after choosing the skill with `/` in the app's message box or at the Claude Code prompt. The issue concerns amounts below the frontmatter, the YAML block that must open every `SKILL.md` and carry the required `name` and `description` fields.

**Fix 1: escape the dollar sign.** Put a backslash in front of it. Claude Code and Claude Desktop on 3P both strip the backslash.

```markdown
Flag any purchase above \$5,000.
```

**Fix 2: drop the dollar sign.** Write a currency code in its place. Be aware that Claude's output can then say USD as well.

```markdown
Flag any purchase above USD 5,000.
```

**Choosing between them.** Either form is acceptable in the instructions. The backslash form keeps the dollar sign in the text, while the `USD` form avoids the symbol completely at the cost of possibly showing up in Claude's wording.

**Mistake to avoid.** Do not carry the backslash up into the `description` field. That field, which tells Claude what the skill does and when to load it, should stay free of the escape. Use `\$` only in the text beneath the frontmatter.